# Planning note: timing a Claude organization data export

For the Primary Owner of a Claude Team or Enterprise plan, the only person who can export the organization's conversation and user data, timing matters before, during and after the request.

**Before: deletions.** Whatever was deleted from the account ahead of the request stays out of the export. This applies to messages, files, and projects, and to both ways they get removed: a user deleting them manually, or enterprise retention settings. If a team intends to clear out old projects and also wants them in an export, the export has to be initiated first.

**Before: files Claude made.** Word, Excel, PowerPoint, and PDF files created by Claude are not in the export, no matter when it is run. Users who want to keep them should download them from the chat while they're still available. Enterprise organizations on the Compliance API have another possible route, as they may be able to retrieve these files through it.

**During: processing.** After "Export Data" is clicked under Organization settings > Data and privacy, there may be a short wait while the export is generated. When processing finishes, a download link goes by email to the address tied to the Primary Owner's account.

**After: the link.** Pick a day when the Primary Owner can act on that email. The link expires 24 hours after it's created and may work just once. Once it has expired, getting a new one means repeating the export.